**Q: TypeScript, Claude in Amazon Bedrock, `bedrock-mantle`. Which class and which import?**

The class is `AnthropicBedrockMantle`, exported by `@anthropic-ai/bedrock-sdk`, which you install with `npm install @anthropic-ai/bedrock-sdk`. Its region option is spelled in camelCase as `awsRegion`, while the request field stays `max_tokens`, as in the Claude API body. Await `client.messages.create` and look for the text block in the response:

```typescript
import { AnthropicBedrockMantle } from "@anthropic-ai/bedrock-sdk";

const client = new AnthropicBedrockMantle({ awsRegion: "us-east-1" });

const message = await client.messages.create({
  model: "anthropic.claude-opus-5-5",
  max_tokens: 1024,
  messages: [{ role: "user", content: "Suggest a name for a build script" }]
});

const textBlock = message.content.find((block) => block.type === "text");
if (textBlock) {
  console.log(textBlock.text);
}
```

Here the model ID `anthropic.claude-opus-5-5` is called in `us-east-1`.